`unauthenticated_user_actor` is an `actor.type` value on Activity objects in the Claude Compliance API Activity Feed. It marks an action that occurred before sign-in completed, and the activity type `sso_login_initiated` is one example. Its key fields are `unauthenticated_email_address`, `ip_address` and `user_agent`. The email field has a different name from the `email_address` field that `user_actor`, the type for signed-in users, carries.